**Changing the managed settings mode and group order together**

An organization can switch its Claude Code managed settings mode and reorder its RBAC Groups in the same request, with both changes written atomically, or it can change just one of the two. The Claude beta API call for this is `POST /v1/organizations/claude_code/managed_settings/configuration`, named Update Claude Code Managed Settings Configuration. The current mode and RBAC Group order can be read with `GET` on that path, the Get Claude Code Managed Settings Configuration endpoint.